**Delegated work still goes to the old agent version**

Suppose a lead agent hands tasks to a reviewer agent in the Claude Managed Agents beta, and the reviewer's system prompt is then updated. The lead continues to point at the reviewer's earlier version, because an update affects only the agent being updated. Moving the lead forward takes a second update, made to the lead itself, that points its reference at the reviewer's newer version. The reference lives in the lead's `predefined_agents` list, under `subagents` or `workflows` in its `multiagent` block.